An engineer maintains a bot that comments on pull requests for a payments codebase. After swapping in Claude Opus 4.8 without touching anything else, she finds that the bot flags fewer of the known bugs in her test set, and she considers rolling back.

Her lower recall, meaning the share of real bugs that get reported, most likely comes from the harness: the prompts and scaffolding around the model, which she tuned for an earlier one. It probably does not signal lost capability. Claude Opus 4.8 is meaningfully better at finding bugs than prior models, and Anthropic's internal evals show gains in both recall and precision (the share of reports that are correct). Her next step is to inspect the review prompt for wording that tells the model to hold findings back.